To undo a temporary request cap on its trivia-game workspace, a mobile studio's script copies the organization's number into the workspace's setting. That leaves a stored copy on the workspace instead of restoring inheritance.

The Rate Limits API has a direct way to remove an override, the workspace's own value for a limiter type. In the `limits` array sent to `POST /v1/organizations/workspaces/{workspace_id}/rate_limits/{rate_limit_id}`, a `value` of `null` clears it, and the workspace goes back to inheriting the organization's value:

```json
{ "limits": [{ "type": "requests_per_minute", "value": null }] }
```

Python SDK code writes `None` for the same thing. The script doesn't need to check first whether an override exists, since clearing a type that has none changes nothing. Admin API credentials are required, and Claude Platform on AWS doesn't support setting workspace rate limits.